Qlane, a browser-testing connector in the Claude marketplace, includes eight tools for test cases and test plans. Six deal with test cases: `create_test_cases`, `draft_test_cases`, `get_test_case`, `get_test_case_drafts`, `list_test_cases` and `archive_test_case`. The other two, `create_test_plan` and `get_test_plan`, deal with test plans.